**`async` and `asyncRewake` on Claude Code command hooks**

`async` and `asyncRewake` are optional fields for Claude Code command hooks, the handlers with `type: "command"`. With `async` set to `true`, the hook runs in the background without blocking. With `asyncRewake` set to `true`, it runs in the background and also wakes Claude if it exits with code 2. Claude then sees the hook's stderr, or its stdout if stderr is empty, as a system reminder, which lets it react to a long-running background failure. The `Interrupt` event ignores both fields.